Who owns a company appears in an equity research initiation report only when the information is disclosed. In that case the report lists major shareholders with their percentages, strategic investors, employee ownership and trends in insider ownership. How the company is governed is described through its entity type, such as C-Corp or PBC (public benefit corporation), its board composition and any special governance features, plus a diagram where applicable. These are the Ownership Structure and Corporate Structure & Governance parts of the initiating-coverage report template in Anthropic's anthropics/financial-services repository.